**I'm in `acceptEdits` mode and the file is under my project folder, reached through a symlinked directory. Why didn't Claude Code auto-approve the edit?**

Check where the link leads. When a write goes through a symlink, and the requested path is inside your working directories while the file it resolves to is outside them, `acceptEdits` mode doesn't auto-approve it.

Auto mode, where a classifier normally reviews actions in your place, treats this case specially too. Unless an allow rule approves the write, you get a prompt and the classifier doesn't decide. The prompt names the resolved path, so you can see the real destination.

This applies to writes that pass through a symlinked directory and to writes made by a Bash or PowerShell command through a symlink.